**`uploads` vs `outputs` under `/mnt/session/`: what's the difference?**

One is for files going in and the other is for files coming out. A Claude Managed Agents (beta) session runs its agent in a sandbox, and the two directories serve opposite roles there:

- `/mnt/session/uploads/` holds the files that you mount through the session's `resources` array. They are read-only copies, so the agent can read them but cannot modify your original upload.
- `/mnt/session/outputs/` is where the agent writes files that you want back. Those files become available through the Files API, scoped to the session.

For example, an agent could read `/mnt/session/uploads/survey.json` and write its summary to `/mnt/session/outputs/summary.md`. Listing a session's files by `scope_id` requires the `managed-agents-2026-04-01` beta header. Amazon Bedrock differs: sessions there get files without the Files API.